The fsi-strip-profile skill, in the investment-banking plugin of Anthropic's anthropics/financial-services repository, marks one rule as critical: company profile slides are created one at a time. Claude is told to build only the current slide with PptxGenJS, show the user an image of that slide with a download link, and then stop. The next slide is not created until the user gives explicit approval.